**The Who can link setting**

**Who can link** is a setting on the **Settings** tab of a Claude Platform OAuth app, used with linked billing (beta). When it reads "only" after the name of the organization that owns the app, nobody can link the app, and attempts return `access_denied` on the redirect URI. This cause is the developer's to fix: select **Any Claude user**, then click **Save changes**.